An NVIDIA OpenShell sandbox name can hold at most 19 characters, drawn from `[a-z0-9-]`. In the claude-quickstarts `openshell/` demo, `on-work.sh`, which creates the sandbox for each managed-agent session, spends those characters on the prefix `shs-` plus the last 15 characters of the session ID. The complete ID is stored in the sandbox's `session` label. Anyone who lengthens the prefix has to take fewer characters of the ID, or `sandbox create` fails with `name exceeds maximum length (N > 19)`.